Someone edits a Terraform-managed channel's Claude Tag `instructions` in claude.ai, and the next apply undoes it: the declared value returns, or the setting is cleared if none was declared. Edits from Slack meet the same fate, as do edits to `enabled`, `model`, `environment_id`, and `guest_policy`. This is how the Anthropic provider treats the beta Claude Tag API for Claude Enterprise organizations. To prevent most such edits while leaving the provider free to work, ask an organization owner to enable Claude Tag read-only mode.